Choosing a language for a new subtitle-editing service, a CTO worries that agent features might be reachable only through raw HTTP outside of one favored SDK.

The Anthropic SDKs include beta support for the Claude Managed Agents endpoints `/v1/agents`, `/v1/sessions` and `/v1/environments`, plus related resources. There are SDK repositories under `github.com/anthropics/` for Python, TypeScript, Java, Go, Ruby, C#, PHP and Rust.

Each repository holds that language's bindings, meaning the classes, methods, namespaces and fields that represent the API in code. To evaluate a candidate language, the CTO can search its repository for these terms:

```
BetaManagedAgents
beta.agents
beta.sessions
```

Some languages spell the namespace differently, so the search may need the local equivalent, such as `client.Beta.Agents` in Go or `$client->beta->agents` in PHP.